**Choosing a toolkit to draw Zoom raw video on Linux**

Displaying video with the Zoom Video SDK on Linux means writing your own renderer, because the Linux SDK has no Canvas API for built-in rendering. The Zoom plugin's guide `raw-data-vs-canvas.md` offers several routes, including Qt (its recommended choice for cross-platform work), GTK paired with Cairo, and SDL2 (which it calls lightweight). Whichever toolkit is picked, the sample class overrides `onRawDataFrameReceived(YUVRawDataI420* data)` and `onRawDataStatusChanged(RawDataStatus status)`, the two callbacks of `IZoomVideoSDKRawDataPipeDelegate`.